A weather-simulation dashboard has Claude pausing while a forecast model runs. The pause is over, and the developer wonders what to send back and in which order.

Under async tools on the Claude Messages API, the pause is Claude's call to the `wait` tool. It gets an ordinary `tool_result` whose text describes the state. In this Python code, `late_results` holds final results of earlier running calls, `running` holds unfinished calls, and `first_results` holds results for the other calls in this response:

```python
if late_results:
    wait_answer = "A result arrived."
elif running:
    wait_answer = f"No news. The wait ended after {held_seconds} seconds."
else:
    wait_answer = "No call is running."
first_results.extend({"type": "tool_result", "tool_use_id": call.id, "content": wait_answer}
                     for call in calls if call.name == "wait")
results = [*first_results, *late_results]
```

The next `user` message therefore lists results for the response's own calls first, `wait` included, and the late final results after them.